A game studio connected Claude to its bug tracker early on, and the operations lead has just noticed that the install was given the wrong identifier. In claude.ai, the page for this MCP tunnel carries a **Beta** badge.

That badge matters before any repair starts. A Claude Enterprise tunnel in claude.ai is a research preview tunnel when its page shows a **Beta** badge, shows **Beta token**, or lacks a **Connect tokens** section. Any one of those signs is enough.

For a research preview tunnel, the procedure for correcting a wrong tunnel domain or ID applies only on release 3.0.0 or later. The lead should therefore find out which release the install runs. On 3.0.0 or newer, he can go ahead with the correction. On anything earlier, he has two routes: follow the steps for upgrading from research preview, or contact the studio's Anthropic account team.